**Picking a model for private chats with Claude in Slack**

*Is there a setting somewhere for my DMs with Claude? I found a picker once and changed it, but my open conversation didn't budge.*

That's expected. The picker is on the **Home** tab of the Claude app in Slack, part of Claude Tag on Team and Enterprise plans. It appears when model selection is enabled for your organization, and it governs one-to-one direct messages. Whatever you choose there is used by new direct message conversations you start with Claude. A conversation already in progress isn't changed by the selector. For that one, ask Claude inside the conversation to switch to the model you want.